Amazon Bedrock and Claude Platform on AWS are different services, even though both provide Claude through AWS. Bedrock is partner-operated, which means that AWS runs the service. Its release schedules vary, it offers a subset of features, and its model IDs begin with `anthropic.`. Claude Platform on AWS is operated by Anthropic and uses bare model IDs such as `claude-opus-5-6`.